A balance of "keeping enterprises in control of their data without abandoning frontier-model safety" is critical to wider use of advanced AI in security-sensitive organizations, according to a statement from Cisco. Stripe described two benefits it expected: added protection against misuse when working with frontier models, and conversation logs retained in its own AWS environment, where Stripe's security controls govern access and review. Both companies were commenting on Anthropic's Enterprise Frontier Safeguards.